A request such as "compare these six vendors, then summarize" breaks into pieces that do not depend on each other. In Claude Managed Agents (beta), the simplest way to spread such work out is to let the agent delegate to duplicates of itself: every duplicate receives one self-contained piece and reports back, and the original agent combines the reports. Cheaper workers can join later. The starting configuration is a `multiagent` block whose roster, the list of agents available for delegation, holds the single entry `{"type": "self"}`.